**Got my usage examples for a Claude Code plugin skill. How do I decide what to bundle with it?**

Use Step 2 of the Skill Creation Process in plugin-dev's skill-development skill, which is about planning the reusable skill contents. Each concrete example gets analyzed in two ways:

1. Consider how to execute on the example from scratch.
2. Identify which scripts, references and assets would help when executing that workflow repeatedly.

Scripts are executable code, references are documentation that Claude loads into context as needed, and assets are files used in the output Claude produces. Working through every example this way produces a list of the reusable resources to include in the skill.